Before committing a change to a Skills Cookbook notebook, a contributor restarts the kernel and runs every cell, then confirms that each file download works and that the generated files are in `outputs/`. Those files should open correctly in their native apps. The contributor also updates the `skills_cookbook_plan.md` checklist and tests in a fresh virtual environment. Together these six items form the Testing Checklist in skills/CLAUDE.md, a file in the claude-cookbooks repository.